The export prompt that Anthropic recommends for a Claude memory import is the text you give your current AI service so that it lists what it has stored about you. It does not have to be used unchanged: you can customize it to exclude any sensitive information before importing into Claude. If the current service supports generating files, you can also ask it to export your memory as a Markdown file and save that copy for your records. Memory imports remain experimental.